**Telling an original from a reference in Notion synced content**

To tell whether a piece of synced content in Notion is the original or a reference to it, check the `synced_from` field that the API returns. A value of `null` identifies the original, and an object of the form `{block_id}` identifies a reference. The field sits next to an optional `children` in the payload `{synced_from: null | {block_id}, children?}`. Anthropic's notion-api skill in claude-tag-plugins lists this as the payload of the `synced_block` type.